**When the whole catalog installs instead of the marked plugins**

An administrator may mark only a few plugins in `marketplace.json` for automatic installation and then see all of them install on Claude Desktop on 3P devices. This happens with a `url` marketplace entry that meets three conditions: it sits on the origin of your bootstrap server or inference gateway and that origin is off the public-host list, it is set to `"required"` or `"auto_install"`, and it lacks a `manifestSha256` pin. The trigger is the device's update to Claude Desktop 19.9903.0.